**Q: I expected the connector listing to be a bare JSON array, but my parser chokes on it. What does a successful response look like, and how do I get past the first batch?**

A 200 response from the Claude API's List Connectors endpoint (`GET /v1/organizations/connectors`) is a JSON object with two top-level fields. `data` is the array of connector objects. `next_page` is a string or null, and it holds the token for the next page. Pass that token as the `page` query parameter:

```bash
curl "https://api.anthropic.com/v1/organizations/connectors?page=$NEXT_PAGE" \
    -H 'anthropic-version: 2026-10-21' \
    -H 'anthropic-beta: ce-connectors-2026-09-16' \
    -H "Authorization: Bearer $ANTHROPIC_API_KEY"
```

Treat the token as an opaque cursor. The `limit` parameter sets the page size, with a default of 20 and a maximum of 100. The Connectors API is in beta and is available only to Claude Enterprise organizations without HIPAA readiness enabled.